A technical writer named Hana uses mods in Claude Code and has two questions after updating. When Claude Code wrote some mods during her session and asked whether to turn them on, was her reply kept? And where does the text go that a colleague's mod adds each time she sends a prompt?

Claude Code 2.1.318 answers both. That release added a record of the user's answer when Claude Code asks to turn on the mods it writes in a session, so Hana's reply is recorded. It also changed the handling of what a mod attaches at `prompt.submit`: the attached content now stays in the user's turn. Before the change, it went out as a system message.